Libraries is the admin permission area on Claude Enterprise custom roles that opens two pages in Organization settings: Plugins & skills and Connectors. Either level, View or Manage, unlocks both pages. A role that holds Libraries at View gets a read-only Plugins & skills page, with no Add menu, no availability settings, and no way to approve or deny publish requests. Like every admin permission, Libraries applies only to members whose role is set to "Custom."